The Google Analytics Skills by PaidSync.ai plugin, available in the Claude marketplace, has two ways of getting at Google Analytics 4 (GA4) data. It can work from GA4 exports that the user supplies, or it can work live through the PaidSync connector that comes bundled with it. Its listing also says that the skills ask for the user's approval before making any change.